Vault creation comes first when setting up workload authorization grants (WAG), the by-request Claude API beta that lets a Claude Managed Agents agent call an MCP server as itself. In the Python SDK:

```python
vault = client.beta.vaults.create(display_name="Service accounts")
print(vault.id)
```

The printed value looks like `vlt_011CZkZDLs7fYzm1hXNPeRjv`. Copy it, because the following step, adding the `wag` credential, needs the vault's ID.